On a workstation with tight default file permissions, a developer of a podcast transcript editor unpacks her agent server download. The unpacking succeeds, yet the server container can't start its programs.

The likely cause is her umask, the setting that removes permissions from newly created files. When the release archive of self-hosted Claude Managed Agents is extracted under a umask stricter than `022`, the binaries lose their execute permission for other users, and the server container of the Docker Compose stack can't start them. The fix is to set the umask to `022` and extract the archive again.

The extraction command follows, where `<archive>` is the archive's name without `.tar.gz`. It ends in the `compose` directory, where the rest of the setup takes place.

```bash
tar -xzf <archive>.tar.gz && cd <archive>/compose
```